At Rafael's company, the AWS sign-in directory lives in `us-east-1`, while the team plans to call Claude in `us-west-2`. Preparing Claude Desktop on 3P (the third-party inference deployment) for Amazon Bedrock with in-app AWS sign-in, he wonders which of the two regions the app wants.

It wants both, in separate string keys. `inferenceBedrockRegion`, available since Claude Desktop version 1.2581.0, is the AWS region of the Bedrock runtime endpoint. `inferenceBedrockSsoRegion`, available since 1.6259.0, is the home region of IAM Identity Center.

```xml
<key>inferenceBedrockRegion</key>
<string>us-west-2</string>
<key>inferenceBedrockSsoRegion</key>
<string>us-east-1</string>
```

In the in-app configuration window, the matching fields are **AWS region** and **AWS SSO region**. The SSO region is set together with the SSO start URL, account ID and role name, so Rafael adds those three keys as well.